A salon owner was charged for a case of shampoo that never arrived. She would like help writing to the supplier, but she does not want an email going out in her name before she has read it.

The ap-processor skill in Anthropic's small-business plugin places charges for undelivered goods among the exceptions the vendor must answer, along with quantity shorts and missing invoices. For that group, the skill tells Claude to draft the vendor-facing message, "but it does not send without approval." The salon owner gets a draft, and it waits until she approves it. This matches how Anthropic describes the whole plugin: "nothing sends, posts, or gets paid without your say-so."

If the disputed bill is also scheduled for payment, the skill points to its `payment_run.md` reference, which covers how disputes interact with a scheduled payment.